**The Claude ecosystem for legal work: components and controls**

Anthropic's guide "Claude for the legal industry" closes with a short account of what the Claude ecosystem for legal contains. It names four kinds of component: connectors, plugins, partner MCP apps (MCP stands for Model Context Protocol), and pre-built agent roles. These span three settings of legal practice, which the guide lists as in-house work, law firm work, and compliance work.

Of the four components, the plugins have a public home. Anthropic publishes the legal plugins that the guide covers in an open-source repository on GitHub, and the guide lists that repository among its resources for getting started.

Beneath all four components sits one set of controls. In the guide's words, all of it "runs on the enterprise controls regulated organizations require." Five are named:

1. SSO, or single sign-on
2. SCIM, the System for Cross-domain Identity Management
3. Audit logs
4. Custom data retention
5. ISO/IEC 42001:2023 certification

The guide introduces these five with the word "including," so they are examples of the controls rather than a closed list. Anthropic makes the claim about the ecosystem as a whole: the connectors, the plugins, the partner MCP apps, and the agent roles are all said to run on these controls, across in-house, law firm, and compliance work.